**No SDK method for the Linked billing OAuth steps**

Looking through an Anthropic SDK for a method that starts a customer's approval turns up nothing, since none of the SDKs covers `auth.claude.com`. For Linked billing, a Claude Platform OAuth beta, you write calls such as the pushed authorization request (the back end POST that begins an approval) as ordinary HTTP. Python developers who have the Anthropic SDK installed can import `httpx2`, which ships with it:

```python
import httpx2

httpx2.post("https://auth.claude.com/v1/oauth/par", json=body, timeout=10)
```

`body` stands for the request's JSON fields.